**We run two instances of our event consumer for redundancy. Both can stay connected to the same Zoom WebSocket subscription at once, correct?**

No. The `setup-zoom-websockets` skill in the Zoom plugin for Claude flags this as important: only one WebSocket connection can be open per subscription at a time, and opening a new connection will close the existing one. A subscription here is the event subscription you add to your Zoom app with WebSockets as the method type, identified by `subscriptionId` in the connection URL. When your second instance connects with the same subscription, the first instance's socket is closed. If both instances also reconnect automatically on close, each reconnection will close the other's connection.